**I shared an artifact from our Claude Team workspace by public link. It pulls from connected apps and has a part that asks Claude questions. My client can open it, but those parts do nothing. Bug?**

That's expected behavior. On Claude Team and Enterprise plans, an artifact that uses connected apps or asks Claude questions can be shared by link when External sharing allows it. However, connected apps and Claude features don't work for people who open the link from outside your organization, or for anyone who opens it without signing in.

Your client is outside the organization, so signing in to Claude won't activate those parts. A colleague who opens the link while signed out hits the same limit.